**Opus is the big model, so I've always ruled it out for low-latency agents. Is that still right?**

Not with fast mode. In the Claude latency optimization cookbook's test (November 2, 2026), Opus 5.5 with fast mode had the shortest task times: p50 of 2.3–3.7s and p90 of 5.1–7.1s. It cleared the 95% accuracy bar in all twelve of its settings (three effort levels, with prefetch and bigger pages each on or off), scoring 96.9–100.0%. At high effort with fast mode and no loop changes, it was the only setting to reach 100.0%.

Price is the drawback, since it was the most expensive option at about $0.056–$0.080 per task. Opus 5.5 at standard speed was left out of that test as too slow for either product.